**Getting the terminal working again**

Sam, a data engineer, couldn't authenticate Claude Code last week: the command line reported that his email didn't match. His admin now says that the OneLogin settings are corrected and the accounts re-synced, and Sam wants to know what to do on his side.

The error came from a OneLogin SSO/SCIM email mismatch, in which SCIM provisioning (seat creation) and SAML single sign-on send Claude different emails. It applies to Enterprise plans and Console organizations using SCIM provisioning. Once the admin has aligned both mappings and completed a full sync, a person whose Claude Code was affected re-runs the login:

```
claude auth login --enterprise
```

Sam then confirms that the email matches his provisioned seat. The check matters because Claude uses email as the primary identifier to match a login to a seat and requires an exact string match.